Drivers on an electric vehicle charging network get their money back when a charger fails mid-session. The developer's first refund tool let the agent fill in the account to credit, so a wrong or manipulated value would send an approved refund to the wrong person.

The network's agent runs on Claude Managed Agents with async tools (beta, header `managed-agents-2026-04-01`), calling tools from scripts. When a custom tool takes a risky step there, the step's values should come from the developer's own records, not from the agent. The refund tool accepts only the refund's ID and looks up the payee. The approval it checks is likewise recorded from the approver. The handler, in the network's own Python code:

```python
def issue_refund(refund_id):
    refund = records[refund_id]
    if not refund["approved"]:
        return "Not approved"
    return send_money(refund["payee"], refund["amount"])
```